A contract analysis agent relies on prompt caching for a long conversation. Its developer wants to let it pause for as long as a batch document conversion takes, however long that is, and asks whether a long pause has any downside.

It has one. With async tools on the Claude API, on a model that supports them, Claude calls the wait tool to wait for a slow result, and the application holds that call by leaving it unanswered. A wait that outlasts the prompt cache's lifetime loses the cache.

The developer controls how long each hold lasts. The time limit is the smaller of Claude's `timeout_seconds` and the `max_wait_seconds` declared on the tool, and her application applies it. She can choose the limit with the cache's lifetime in mind. A shorter hold doesn't abandon the conversion, because Claude can call `wait` again.